An engineering manager is writing onboarding notes for new testers at an education company. She wants to explain, in order, which steps the AI agent is meant to follow when someone asks it about hand-executed testing in TestDino.

The testdino-manual-runs skill, in the TestDino plugin, gives a preferred flow of six steps:

1. `health`, called only if `projectId` is unknown.
2. `list_manual_runs`, to discover runs by name, state, release, environment or tags.
3. `get_manual_run`, to inspect one run's metadata and rollup stats.
4. `create_manual_run` or `update_manual_run`, for run-level metadata changes.
5. `list_run_test_cases`, before any individual case in a run is changed.
6. `update_run_test_case`, to assign a case, change its result or update elapsed time.

The sequence narrows from the project to its runs, then to one run, and finally to single cases.